**"Add new comments to the conversation" (Zoom Revenue Accelerator)**

"Add new comments to the conversation" is the Zoom Revenue Accelerator endpoint whose deprecated and current entries differ in the Zoom plugin's granular scopes reference. The version marked [Deprecated] is listed with `zra:write:conversation_comment`, whereas the current version is listed with `zra:read:list_conversation_comments`; both also appear in an `:admin` form. Most of the product's Accounts and Conversations endpoints are likewise listed twice, deprecated and current, but usually with identical granular OAuth scopes.